**A saved approval for updating records no longer counts**

Aiko, a sales representative, long ago told Claude it could always update deals in her CRM connector. Today Claude Desktop on 3P (third-party) asks her again. She worries that she must now click through every single update and that her nightly scheduled cleanup will break.

Her administrator switched off `mcpWriteToolsAlwaysAllowEnabled` ("Allow persistent approvals for write tools"), which governs "Always allow" for MCP tools that are not marked read-only. With the key off, approvals people saved for those tools stop applying, and that is why Aiko sees the prompt. She can still allow the update tool for one task, and scheduled tasks keep their approvals, so the nightly cleanup is not affected by this key.

The setting has an effect only while `mcpPersistentAlwaysAllowEnabled` is on.